**When a session stops with `requires_action`, how do I find the blocked calls and wave them all through?**

The IDs are in `stop_reason.event_ids` on the `session.status_idle` event, which Claude Managed Agents (beta) emits when the agent is waiting for input. Send one `user.tool_confirmation` per ID, and leave the loop on `end_turn`. In Python:

```python
with client.beta.sessions.events.stream(session.id) as stream:
    for event in stream:
        if event.type == "session.status_idle" and (stop_reason := event.stop_reason):
            match stop_reason.type:
                case "requires_action":
                    for event_id in stop_reason.event_ids:
                        client.beta.sessions.events.send(
                            session.id,
                            events=[
                                {
                                    "type": "user.tool_confirmation",
                                    "tool_use_id": event_id,
                                    "result": "allow",
                                },
                            ],
                        )
                case "end_turn":
                    break
```

Use this loop only in a session that has no custom tools and doesn't run in a self-hosted sandbox. It also acts only on idle events, and with workflow runs open or async tools, a call can wait while the session stays `running`.